**How do I get Inspect Element in the Claude task pane in Excel for Mac?**

Turn on Office developer extras, the first of three gates that the claude-for-msft-365-install plugin's debug command lists for inspecting the Claude Office add-in on macOS. Quit the Office app first, then run the command for each app:

```bash
defaults write com.microsoft.Excel OfficeWebAddinDeveloperExtras -bool true
defaults write com.microsoft.Powerpoint OfficeWebAddinDeveloperExtras -bool true
defaults write com.microsoft.Word OfficeWebAddinDeveloperExtras -bool true
```

With that setting on, right-click → **Inspect Element** appears inside the add-in's task pane. The other two gates are Safari's Develop menu and, on macOS Sonoma and later, the Developer Tools allowlist in System Settings.